An on-call engineer needs her team's rollback procedure right now. It lives in a Claude Code skill named `rollback` (a skill is a `SKILL.md` file of instructions for Claude), but Claude hasn't picked it up from her request, and she has no time to keep rewording.

She doesn't have to wait for Claude to choose it. In Claude Code, a skill that isn't triggering can be invoked directly by typing `/` and its name, in the form `/skill-name`:

```text
/rollback
```

This works only if the skill is user-invocable. There is a second outcome to watch for: if Claude Code doesn't recognize `/rollback` either, she should check whether Claude Code refused the skill's name.